One of the three AI Companion helpers in the Zoom Windows Meeting SDK is deprecated, and its name is close to that of a sibling. The Zoom plugin's singleton hierarchy guide (in Anthropic's knowledge-work-plugins repository) tags `IMeetingSmartSummaryHelper` as `[LEAF - DEPRECATED]`, whereas `IMeetingAICompanionSmartSummaryHelper` and `IMeetingAICompanionQueryHelper` have no such warning. All three are Level 3 interfaces in the SDK's tree of singletons, reached through `IMeetingAICompanionController`.